**Q: We denied all the memory store write actions for a role on Claude Platform on AWS, yet new memories keep showing up after that role runs agent sessions. How?**

Check two things. The deny has to name all four IAM actions to close every write route under `/v1/memory_stores`: `CreateMemoryStore`, `UpdateMemoryStore`, `ArchiveMemoryStore`, and `DeleteMemoryStore`, each with the `aws-external-anthropic:` prefix.

If that list is complete, the likely path is sessions. A principal that holds `CreateSession` (the action for `POST /v1/sessions`) can still attach a memory store to a session with `read_write` access, which is the default. The agent running in that session can then write to the store, even though the role itself can't call the memory store write routes.